**Q: We put a handful of hosts in `allowedEgressHosts` for Claude Desktop on third-party (3P). Does that completely fence in the built-in browser, or do we need something else?**

It limits the browser but doesn't seal it. When `allowedEgressHosts` lists specific hosts, Claude can open only sites on that list under the default `allow` site policy (`builtinBrowserDefaultDomainPolicy` unset or `allow`). The list also limits what pages load and send.

Two gaps remain. A link, button, form, or script on an allowed page can still reach a site you've blocked, including one that `allowedEgressHosts` leaves out. Claude Desktop also doesn't check some connections that a page's scripts open. Enforce the same limit at your firewall or proxy too.